**Looking at the Create RBAC Group response, I see two kinds of IDs. Which one is the group and which is something else?**

The prefixes tell them apart. In the example response from the Claude API's beta endpoint `POST /v1/organizations/rbac_groups`, the group's own identifier is in `id` and begins with `rbac_group_`. The `role_ids` field is an array of role IDs, and the example entry begins with `rbac_role_`:

```json
"id": "rbac_group_012rppKaSVsmTo6NqRDXQXNF",
"role_ids": [
  "rbac_role_016J8xVtKpDq3Wy9ZmN2hR4s"
]
```

Parse `role_ids` as a list even when, as here, it holds one item. Only Claude Enterprise organizations can use the RBAC Groups API.